**Q: Since the Governance WG stewards MCP's community docs, can it just merge an update to my Interest Group's charter page?**

It can't. The MCP Governance Working Group stewards governance content under `docs/community/` in the Model Context Protocol project, but two kinds of pages call for tighter collaboration with their owner. The first is any page whose owner is assigned outside the Governance Working Group. The second is the set of Working Group and Interest Group charter pages that CODEOWNERS gates to Core Maintainers. For both, the Governance Working Group proposes changes and does not land them. An Interest Group charter gated that way falls into the second category, so the group can put an update forward but cannot merge it.